**The terminal step of the escalation ladder**

The terminal step, in the `oncall-setup` skill of Anthropic's oncall-kit, is what happens when an escalation itself goes unacknowledged. Claude asks the team to choose it during Phase 2 (Interview). The skill names three possibilities: a repeat-page through the pager's escalation policy, a wider channel post, or an explicitly accepted "unattended until morning" posture. Its rule is that the ladder must end somewhere deliberate.